**Q: Do I need a special header to restrict domains on Claude's web search and fetch tools?**

That depends on the API. Through Managed Agents, where the feature is in Beta, you need this beta header value:

```
managed-agents-2026-04-01
```

A beta header gives access to features before they join the standard API. This is the only required beta header for web domain restrictions, and it applies to Managed Agents alone.

Through the Messages API, the feature's status is Available and that header does not apply. You set `allowed_domains` or `blocked_domains` on the `web_search` or `web_fetch` tool in the request. With Managed Agents, you use `managed-agents-2026-04-01` and set those same fields on the matching entries of the agent toolset.